**Q: We're bringing on about 30 people next month. Do I really have to email each one a separate invitation to our Claude Team organization?**

No. On Claude Team and Enterprise plans, an admin can share a single invite link, a URL that lets teammates join the organization directly without individual email invitations. Anyone with the Admin role or higher can manage that link, which covers four actions: generating it, copying it, disabling it, and regenerating it.

Check one thing before you plan around it: invite links are not available to organizations that use SSO (single sign-on). Also, only people whose email address is on your organization's allowed domains list can join through the link.